An alerting job written by a site reliability engineer, Fatima, is meant to warn the team when a Claude Code agent loses all of its default repositories. It fires on nearly every agent edit, because it treats any empty repository list as a removal.

Her data comes from the `ccr_agent_updated` activity in the Compliance API feed (`GET /v1/compliance/activities`). There, `default_source_urls` is populated only when the update changed the repositories, so emptiness alone proves nothing. An empty list means every default repository was removed only when two further conditions both hold: "default_source_urls" is listed in `updated_fields`, and `omitted_source_url_count` is 0. In Python, with `a` as one activity record:

```python
removed_all = (
    "default_source_urls" in a.get("updated_fields", [])
    and not a.get("default_source_urls")
    and a["omitted_source_url_count"] == 0
)
```